A recipe app shows a "reasoning" panel above each answer. Its developer uses manual extended thinking and notices that the panel fills when Claude decides to query the ingredient database but stays empty for the reply written after the data comes back. He suspects his parser.

The parser may be fine. In the Claude API, once tool results have been passed back, Claude answers with text alone and produces no further thinking until the next `user` message. The exception is interleaved thinking, which lets Claude think between tool calls, including after results arrive.

He has two options. The app can treat an empty panel after a `tool_result` as normal and display just the text. If he wants reasoning about the returned ingredients, he needs interleaved thinking: requests using adaptive thinking get it automatically, while under manual extended thinking its availability depends on the model.